**Q: I'm reading through Claude Code's `settings-hipaa.json` for the first time and see keys about remote control, syncing and sessions. What do those turn off, and does `autoMode` switch auto mode off too?**

Six keys in the HIPAA settings example cover that group: `disableRemoteControl`, `enableArtifact`, `syncClaudeAiSkills`, `syncClaudeAiPlugins`, `crossSessionInbound` and `skillOverrides`. Together they turn off Remote Control, artifact publishing, claude.ai skill and plugin sync, inbound messages from other sessions, and the `/auto-mode-setup` command.

The `autoMode` key doesn't switch auto mode off. Auto mode, in which a classifier reviews each action in place of a person, stays available, and the key keeps its built-in rules in force.